Enabled is the default state of dynamic workflows (agent-written programs that run many agents in phases) once a Claude Managed Agents (beta) agent uses the right multiagent type. Even so, state the setting explicitly instead of relying on the default. In the Python SDK, the argument passed when creating the agent looks like this:

```python
multiagent={"type": "multiagent_20261001", "workflows": {"type": "enabled"}}
```

The type that carries the setting is `multiagent_20261001`. It works under the `managed-agents-2026-04-01` beta header and is not an option on Amazon Bedrock, where only `coordinator` is accepted.